`from anthropic import AnthropicVertex` brings in the Python SDK client for Claude Models on Google Cloud (Google managed). Creating the client takes your project ID and a region value, and `"global"` selects the global endpoint:

```python
from anthropic import AnthropicVertex

project_id = "MY_PROJECT_ID"
region = "global"

client = AnthropicVertex(project_id=project_id, region=region)
```

Put your own project ID in place of `MY_PROJECT_ID`. During a migration from Claude Models on Google Cloud (Anthropic managed), these lines take over from `client = AnthropicGoogleCloud()`, a client that is also imported from `anthropic` and that the migration example creates without arguments.